**How to send a Claude Enterprise MCP tunnel's traffic through a forward proxy (Helm)**

Follow these steps only if your network has a forward proxy. That proxy is separate from the tunnel stack's own proxy, and only connections to Anthropic use it.

1. **Write the address.** Begin it with `http://`, as in `http://proxy.example.corp:3128`. Two components receive it in the `HTTPS_PROXY` environment variable: the setup component and the tunnel client. Leave `HTTP_PROXY` unset. `NO_PROXY` is unnecessary, since nothing except Anthropic-bound traffic goes through the forward proxy.

2. **Handle credentials outside the address.** The pod spec and the Helm history both store the value, so a username or password must stay out of it. If the forward proxy demands credentials, the preferred approach is a rule that admits the tunnel stack without them.

3. **Merge the variable into `values.yaml` twice.** Reuse keys that already exist, such as `tunnel`.

   ```yaml
   setup:
     extraEnv:
       - {name: HTTPS_PROXY, value: "http://proxy.example.corp:3128"}
   tunnel:
     client:
       extraEnv:
         - {name: HTTPS_PROXY, value: "http://proxy.example.corp:3128"}
   ```

4. **Point to any images you built for the forward proxy.** Set `repository` and `digest` under `gateway.image` for the `tunnel-gateway` image, and under `tunnel.client.image` for the `tunnel-client` image. Put these beneath the existing `gateway` and `tunnel` keys.

5. **Prepare the pull Secret for those images.** Name it under `imagePullSecrets`, and create it before the deployment.

6. **Check the rendered chart.** The images in the output should carry your digests.